# Troubleshooting: a Remove User request to the Claude API fails

**Symptom.** You called `DELETE /v1/organizations/users/{user_id}`, the Claude API's beta Remove User endpoint, to remove a member from your organization, and the response had an error status in place of 200.

**Where to look.** Open the response body and read `error.details.error_code`. The errors specific to this endpoint are identified by the value at that location. If you saved the body to `response.json`, `jq` extracts it:

```bash
jq -r '.error.details.error_code' response.json
```

**Codes specific to Remove User.**

| HTTP status | `error.details.error_code` |
|---|---|
| 400 | `cannot_remove_last_member` |
| 403 | `api_key_requester_unconfirmed` |
| 403 | `sandbox_egress_restricted` |
| 409 | `concurrent_membership_change` |

Statuses 400 and 409 each have one endpoint-specific code: `cannot_remove_last_member` arrives with 400, and `concurrent_membership_change` arrives with 409. Status 403 is shared by two. A log entry that says only "403" cannot tell you whether the failure was `api_key_requester_unconfirmed` or `sandbox_egress_restricted`, so record the code together with the status.

**If none of the four codes appears.** Remove User, like every method of the Claude API, can also return the general HTTP errors. For that reason the status number does not prove that one of the four codes above applies. Confirm by reading the code in the body, and when you find no match, treat the failure as one of the general errors.